**I expected a generic `"type": "file"` content block for anything I upload to the Claude Files API. Where is it?**

In the Claude Messages API, `"type": "file"` appears inside a `source` object. The block itself is chosen by the kind of file you uploaded, and there are three choices.

A PDF (`application/pdf`) goes in a `document` block for text analysis and document processing. Plain text (`text/plain`) uses `document` too, for text analysis and processing. Pictures go in an `image` block. Datasets and other files, whose MIME type varies, go in a `container_upload` block, which hands them to the code execution tool for data analysis or visualization.

So a PDF report, a `.txt` transcript, a photo and a dataset would use `document`, `document`, `image` and `container_upload` respectively, each carrying the file's `file_id`.